**The `code` callback parameter: single use, with a safe resend**

`code` is the value that `auth.claude.com` sends to your redirect URI once a customer approves your app for Linked billing, a beta feature of Claude Platform OAuth. Your back end trades it for a connection ID and OAuth tokens. It is good for one exchange and expires after 5 minutes. When the exchange times out, you can still submit that code a second time without harm. A first attempt that never arrived lets the resend succeed inside the 5 minutes. A first attempt that did arrive makes the resend fail with `invalid_grant`, and nothing changes.